Claude Science's cloud environment, where Claude runs code by default, comes with NumPy, pandas, SciPy, Matplotlib, and other common scientific packages ready to use. Asking Claude in a chat is the way to check whether a given package is there. R and additional package installs need the setting **Use the internet while making files** turned on; some accounts label it **Allow network egress**. An Owner controls that setting on Team and Enterprise plans.